A veterinary clinic's appointment assistant runs on the Claude API, and its owner wants the monthly spend down by Friday. The developer's instinct is to start changing settings at once. The `/claude-api cost-optimize` workflow begins with Step 0 instead, which settles three things before any cost lever moves: the scope (which code is under review), the quality bar (the check showing that answers are still good) and the baseline cost per task (what one completed job costs today). Answers come from the request and the repository where possible, and from the developer otherwise, since the workflow is interactive by design. All three appear at the top of the report, and the baseline value may read "pending Step 1" at first.